**`status.last_checked_at` showing the same time for days**

`status.last_checked_at`, returned by the Claude Admin API for a customer-owned storage bucket, records when the latest check that reached a result ran. Anthropic's check runs daily, so a value that stays put means the check is ending without a result. During that stretch, `status.healthy` holds its previous value, and Claude API organization webhooks (beta) might send neither `external_storage.failed` nor `external_storage.recovered` until a check reaches a result again. A removed or changed IAM role can be the cause, so review the roles that give Anthropic access to the bucket.